**My understanding is that linking flips a customer to "they pay for everything, at the prices I get from Anthropic." Correct?**

Both halves are off. On price, requests that you mark as customer-paid under Linked billing (a beta Claude Platform OAuth feature) are billed by Anthropic to the customer's organization at the customer's own rates, and the Linked Billing Beta Terms set out how customers are charged.

On scope, the payer is decided on each Claude API request, so one customer's usage can be divided. Set `bill_to` to `user_profile` in `billing_policy` for the requests that the customer covers, and use `self` or omit `billing_policy` for the ones that you cover. Splitting isn't possible if Anthropic has limited your organization to billing customers, because you then can't pay for requests yourself.